`iss`, `aud`, `sub`, `azp`, `email`, `email_verified`, and `exp` are the claims in a decoded Google identity token for Claude API Workload Identity Federation (WIF). The issuer `iss` is `https://accounts.google.com`, and the audience `aud` is `https://api.anthropic.com`. The `email` claim is present when the token is requested from the metadata server with `format=full`. An example payload:

```json
{
  "iss": "https://accounts.google.com",
  "aud": "https://api.anthropic.com",
  "sub": "104892...",
  "azp": "104892...",
  "email": "inference-worker@my-project.iam.gserviceaccount.com",
  "email_verified": true,
  "exp": 1775527120
}
```